**Spotting required and auto-install plugins in Claude Code telemetry**

A plugin that an organization marks as required or auto-install in **Organization settings** on claude.ai is labeled `"admin-install"` in Claude Code's OpenTelemetry data. Versions earlier than v2.1.246 labeled such plugins `"user-install"` or `"seed-mount"`, so records from older clients can't be filtered the same way. The full set of labels is `"default-enable"`, `"org-policy"`, `"admin-install"`, `"seed-mount"` and `"user-install"`. They appear in `enabled_via`, an attribute of the session-start event `claude_code.plugin_loaded`.